**Version notes: redrawing, clearing and copying in Claude Code fullscreen rendering**

Some behavior in the Claude Code CLI's fullscreen rendering, a research-preview mode that draws on the terminal's alternate screen buffer, has changed between releases. Advice written for an older version can therefore be wrong for a newer one.

**How it works now**

`/clear` starts a new conversation. `Ctrl+L` is a display repair: press it when the screen looks garbled or partially blank, and Claude Code redraws with the conversation and your typed input left in place. `Cmd+K` matches `Ctrl+L` when the terminal passes the shortcut through to Claude Code. iTerm2 does not pass it through and clears its own screen, after which Claude Code notices the cleared screen and repaints the conversation. Inside GNU screen, long selections are copied to the clipboard.

**How it worked earlier**

| Versions | Earlier behavior |
| :- | :- |
| Before v2.1.219 | Copying a selection longer than roughly 570 characters inside GNU screen printed base64 text into the window instead of copying it. |
| Before v2.1.238 | Pressing `Ctrl+L` twice within two seconds ran `/clear`. |
| From v2.1.260, before v2.1.280 | `Ctrl+L`, or `Cmd+K` where it reached Claude Code, cleared the screen in fullscreen rendering. |

Two people can thus describe `Ctrl+L` differently and both be right. Someone on a release older than v2.1.238 saw a quick double press start a new conversation, while someone on a release from v2.1.260 up to, but not including, v2.1.280 saw a single press clear the screen.